Music teachers using a practice-log app can send a typed note, a recorded clip of a student, or a scanned score as a document. The developer routes the app's OpenAI SDK calls to Claude for a trial. Typed notes go through, while clips and documents fail with a 400 error.

Claude's OpenAI SDK compatibility layer supports neither audio nor file inputs. Any request that includes an `input_audio` content part or a `file` content part returns a 400 error. These parts are rejected outright, unlike most other unsupported fields, which the layer ignores without an error.

For the trial, the developer should keep both content part types out of the requests. If reading PDF scores matters, PDF processing belongs to the full feature set of the native Claude API, which is the route to use for it.